**Who decides that a command runs outside the sandbox (TypeScript Agent SDK)**

A command can leave the sandbox in two ways, and they differ in who starts it. In the first, the developer lists commands ahead of time, such as `'docker *'`, and a call that an entry applies to runs unsandboxed automatically, without the model taking part. In the second, the model itself asks by putting `dangerouslyDisableSandbox: true` in the tool input, and the request is subject to Claude Code's permission evaluation. The first route is the `excludedCommands` list, and the second is switched by `allowUnsandboxedCommands`. This configuration keeps only the first route:

```typescript
sandbox: {
  enabled: true,
  excludedCommands: ["docker *"],
  allowUnsandboxedCommands: false
}
```